**Issue references aren't clickable in your terminal**

A colleague of Tomás can click the issues Claude mentions, yet on Tomás's machine `acme/billing#88` shows up as ordinary text in Claude Code. Both work in the same github.com repository, so the difference may lie in the terminal: Claude Code doesn't always detect hyperlink support.

`FORCE_HYPERLINK` settles the matter when detection fails. It takes one of two values for issue reference links, the clickable `owner/repo#123` mentions in Claude's replies:

- `FORCE_HYPERLINK=1` turns the links on.
- `FORCE_HYPERLINK=0` keeps every reference as plain text.

Tomás wants to click through, so `1` is his value, and his terminal still needs to support hyperlinks for the click to work. Someone who prefers unlinked text picks `0`. With `1` set, the usual exceptions remain, so a bare `#88` or a reference inside a code block is not linked.